**Letting an agent work in a Git repository on your own server**

Repository work on a self-hosted Claude Managed Agents server begins with a server setting: the host of the Git repository has to be allowed. Developers who follow Anthropic's hosted Accessing GitHub guide have a second item to configure, because the example agent in that guide depends on one more host being approved. That approval is made on the server's allowlist for MCP servers, and the host to add is `api.githubcopilot.com`.